The SpotDraft plugin for Claude includes these eleven tools for retrieving contract information from a connected SpotDraft workspace:

```
get_contract_list
get_contract_details
get_contract_content
get_contract_status
get_contract_types
get_contract_versions
get_contract_activity_log
get_contract_approvals
get_contract_download_link
get_contract_key_pointers
get_related_contracts
```

Ten of the names begin with `get_contract_`, and `get_related_contracts` is the one that follows a different pattern. All eleven appear among the tools in the plugin's Claude marketplace listing.